The end-user rollout kit for Claude Enterprise on Claude Academy has four pieces addressed to all employees, each explaining unified Claude, the combined chat and Cowork experience. The announcement template goes out a few days before each group gets access. "What's changing for you" is a page linked from that announcement. The quick-start covers the first week each group has access. The end-user FAQ is linked from both the announcement and the company intranet.